Roughly 80% off the cost of background memory updates is the saving that the Claude Cookbook reported in its January 2026 session memory compaction recipe, which is written in Python and uses `claude-sonnet-4-6`. Those updates are the background Claude API calls that keep a long conversation's summary current so that compaction can happen instantly. The technique behind the saving is prompt caching, switched on by marking a message block with `cache_control`.

```python
content_block["cache_control"] = {"type": "ephemeral"}
```